Halfway through writing a benchmark script, the developer of a school-timetable assistant stops: running it would cost money, just to learn what one generated timetable costs on the Claude API today.

The baseline cost per task should be the cheapest honest number obtainable, so history is tried first, because it is free. It exists in two forms. The first is the usage and cost reports. They supply the dollars but not the number of tasks, so the count of timetables to divide by has to come from the developer or from the application's own logs. The second is the `usage` objects the application has logged itself, rolled up per task, with regular input, cache writes, cache reads and output each priced at its own rate from the pricing page.

A paid baseline run comes into play only if neither form yields a number.